**A Slack channel still on the old Claude bot**

If a Slack channel remains on the older version of Claude instead of Claude Tag, mentioning `@Claude` there returns a notice in place of an answer. The notice says the legacy Claude in Slack bot is retired. Take it to whoever manages the organization's claude.ai account, because this Claude admin has to resolve it. The version the channel is still using is called **Legacy (disabled)**.